# Worked example: one message through a two-way webhook channel

This trace follows one message through `webhook.ts`, a Claude Code channel written in TypeScript for Bun. A channel is an MCP server that pushes events into a Claude Code session. The feature is in research preview, and Team and Enterprise organizations have to turn it on explicitly.

The script listens through `Bun.serve` with `port: 8788`, `hostname: '127.0.0.1'` and `idleTimeout: 0`. The last option stops idle streams from being closed, which matters for the first step.

**Watch for replies.** A developer runs `curl -N localhost:8788/events`. The route `GET /events` returns a Server-Sent Events (SSE) stream with `Content-Type: text/event-stream` and `Cache-Control: no-cache`.

**Post a message.** A second terminal POSTs the text `is main green?` to `/`. After the `Host` and `Origin` check passes, the handler runs this code, where `mcp` is the MCP `Server` instance, `url` is the parsed request URL and `nextId` starts at 1:

```ts
if (req.method !== 'POST') return new Response('POST only', { status: 405 })

const body = await req.text()
const chat_id = String(nextId++)
await mcp.notification({
  method: 'notifications/claude/channel',
  params: {
    content: body,
    meta: { chat_id, path: url.pathname, method: req.method },
  },
})
return new Response('ok')
```

The first POST gets `chat_id` `"1"`, and the next gets `"2"`. The `ok` response means only that the notification was written to the transport, because Claude Code doesn't acknowledge notifications.

**The answer returns.** The server's `reply` tool requires two strings: `chat_id`, the conversation to answer in, and `text`, the message. When that tool is called with `chat_id` `"1"`, the call handler writes `Reply to 1: ` plus the text to every SSE listener and returns `{ content: [{ type: 'text', text: 'sent' }] }`. A call to any other name throws an `unknown tool` error. A real chat bridge would POST the reply to its platform in place of the SSE broadcast.